**Q: What's inside `usage` on a Managed Agents `session.usage` event? Just input and output tokens?**

It holds more than that. In the Claude Managed Agents API (beta), the `usage` object is the session's cumulative total at snapshot time, with seven fields:

- `input_tokens`: input tokens consumed across all turns
- `output_tokens`: output tokens generated across all turns
- `cache_read_input_tokens`: tokens read from the prompt cache
- `cache_creation`: tokens used to create prompt cache entries, broken down by cache TTL
- `server_tool_use`: server-executed tool usage across all turns
- `list_cost`: cumulative cost at public list rates
- `active_seconds`: time during which at least one thread was running

All seven are optional, so your parser should handle any of them being absent. Because the values are cumulative, adding several snapshots together would overcount.